Halfway through a Claude Code session inside an offline container, Lukas decides he wants Claude to stop asking for approval altogether. He presses Shift+Tab to switch permission modes but can't reach the one that skips the checks.

The mode he's after is `bypassPermissions`, and it can't be entered from a session that was started without it enabled. Lukas has to enable it at launch, either with the setting `permissions.defaultMode: "bypassPermissions"` or with a flag:

```bash
claude --permission-mode bypassPermissions
```

The `--dangerously-skip-permissions` flag is equivalent. The mode disables most permission prompts and safety checks, so it should only be used in isolated environments like containers, VMs, or dev containers without internet access, where Claude Code cannot damage the host system.